# Connectors in Claude Tag: What They Are and Who Manages Them

Claude Tag lets teams give Claude work from Slack, and it is useful before any outside tool is attached. Working from Slack content alone, Claude can catch a team up on a channel or thread, triage a request channel, turn a discussion into a doc, and track a project from channel history.

A **connector** extends that reach. It hands Claude a credential of its own for one of the organization's tools, such as a Datadog API key or a warehouse service account, so that Claude can act in that tool from Slack channels. Any service with an HTTP API can be added. Six categories cover most of the work that teams assign: knowledge and docs, code, data warehouse, monitoring, issue tracking, and go-to-market. Admins should begin with whichever categories match what their teams already do.

Connectors that an admin adds belong to the **agent identity**, not to any individual. They are separate from personal claude.ai connectors, which apply in one-to-one DMs. One case crosses over: in a channel, Claude can use a member's own connectors for that member's own tasks, but only after the member allows it.

Adding connectors and bundles is restricted. The person doing it needs the **Owner** role or the **Claude Tag Admin** permission in the Claude organization. Both connectors and bundles are managed in **Organization settings > Claude Tag** (https://claude.ai/admin-settings/claude-tag) under **Claude's access**. That area appears once the **Enable Claude Tag in Slack** switch is on.